With a chat's `claude_file_` IDs in hand, a Claude Enterprise organization can remove those files at either point: while the chat still exists or after it is gone. Use by a different chat or project does not protect a file from removal, and an ID whose file has already been deleted gets a 404 response. The Compliance API endpoint that behaves this way is Delete file.